A send-to-user tool is a client-side tool recommended for long, asynchronous agents built on Claude Fable 5. It delivers a message to the user verbatim without ending the agent's turn. Your application renders the input in its UI and returns a simple acknowledgement as the tool result.

```json
{
  "name": "send_to_user",
  "description": "Display a message directly to the user. Use this for progress updates, partial results, or content the user must see exactly as written before the task finishes.",
  "input_schema": {
    "type": "object",
    "properties": {
      "message": {
        "type": "string",
        "description": "The content to display to the user."
      }
    },
    "required": ["message"]
  }
}
```